**Design note: keys and scopes for Claude Enterprise member tooling**

An internal tool that manages members of a Claude Enterprise (claude.ai) organization depends on an Enterprise Admin API key, and the key's scopes (its named permissions) set what the tool can do.

*Directory view.* Showing the roster calls `GET /v1/organizations/users`, which orders members from most recently added to oldest and needs `read:members`.

*Role changes.* Switching someone between `user` and `managed` calls `POST /v1/organizations/users/{user_id}` with `write:members`. A `managed` member gets permissions from custom roles attached to their groups, so moving someone to that role adds a second requirement, `write:rbac_groups`. The tool should not offer `owner`, `membership_admin` or `primary_owner`, nor edits to people who hold them: such requests get a 400, and those roles live in claude.ai organization settings. Role updates also get a 400 where advanced SSO or advanced SCIM provisioning puts the identity provider in charge of roles.

*Key provisioning.* A key holding `write:members` is confined to the organization that it was created in. With several linked organizations, the tool stores one key per organization, each issued by that organization's primary owner. For the beta sign-out endpoint, the key should exist before an incident, with `read:members` selected too so that one key handles email lookups.

*Manual fallback.* If a key is missing, an owner can open the Members page of claude.ai organization settings and choose **Sign out everywhere**. It ends the same sessions, trusted devices and OAuth tokens as the endpoint and drops the same push-notification registrations. Owners can't apply it to themselves and use their own claude.ai account settings for their sessions.